The error type `session_rate_limited_error` covers only one of the two kinds of rate limit that a scheduled deployment in Claude Managed Agents (beta) can hit. It is written to a deployment run immediately when creating the session is rate-limited. The platform makes no retry and tries again at the next occurrence of the cron schedule. Rate limits on the API calls made inside a running session are a separate matter, and the session handles those itself.